When a regulator has no feed, or its RSS has been retired, monitoring it takes one of three workarounds. Someone can check by hand and use the "manual entry" path; newsletters can be forwarded by email, provided a Gmail/Outlook MCP integration is in place; or the web page can be watched for changes, a capability that is not currently built in. These options are set out in the Regulatory Source Catalog of reg-feed-watcher, a skill in the regulatory-legal plugin of Anthropic's claude-for-legal repository.